An agent that keeps executing tasks accumulates tool results, and it can run longer without manual intervention if stale ones are removed as token limits approach. Anthropic says this removal also improves effective model performance, since Claude attends only to context that is relevant. The Claude Developer Platform feature that does the clearing automatically, dropping stale tool calls and results from the context window while keeping the conversation flow intact, is context editing. Anthropic announced it on September 29, 2025, when Claude Sonnet 4.5 was its latest model.